To stop losing the agent's early output, the maker of a board-game rulebook editor rearranged the C# code so that the feed is requested one line above the prompt. Output still goes missing. The session runs on Claude Managed Agents (beta), whose server-sent event (SSE) stream carries only what happens after the connection exists; nothing earlier is replayed. The catch is that plain `StreamStreaming` doesn't connect when called. It connects at the first read, which in this app comes after the prompt has gone out. Calling it through `WithRawResponse` and awaiting it opens the connection before anything is sent.

```csharp
using Anthropic.Models.Beta.Sessions.Events;

var events = client.Beta.Sessions.Events;
using var stream = await client.Beta.Sessions.Events.WithRawResponse.StreamStreaming(session.ID);

await events.Send(session.ID, new()
{
    Events = [new BetaManagedAgentsUserMessageEventParams
    {
        Content = [new BetaManagedAgentsTextBlock { Text = "Tidy the setup chapter" }],
    }],
});
```

Reading then proceeds with `await foreach (var e in stream.Enumerate())`.